A novel-writing assistant condenses the first hundred exchanges about plot and characters into a long summary, then sends it at the start of every following request. The developer wants that unchanging opening to be cached.

The summary comes from on-demand compaction, a Claude API beta enabled with the `compact-2026-09-04` header. A request with `"compaction": {"type": "summarize"}` returns a `compaction` block containing summary text and a signature, and that block goes first in `messages` from then on.

Prompt caching works with this block directly. Putting `cache_control` on the compaction block places a cache breakpoint after the summary, ahead of the writer's newer turns. The block's `content` and `signature` must stay as the API returned them, since changing either produces a 400 error, and each request carrying the block still needs the beta header.